Expressing a $20 limit for a session in the Claude Managed Agents beta takes a quantity and a unit of money. The quantity is a whole number of US cents in string form, here `"2000"`, and goes in `amount` (`Amount` in C# and Go). The unit goes in `currency` (`Currency` in C# and Go), where `USD` is the sole supported choice at present. Together the pair makes up the budget's `max_list_cost`, known as `maxListCost` in Java and PHP and `MaxListCost` in C# and Go.